Status colors on a business page need to keep their meaning, so Anthropic's small-business plugin holds these semantic tokens apart from its accent and never uses them for branding:

```css
--good: #2E7D4F;
--warn: #B9781F;
--critical: #B3392C;
```

The remaining defaults cover primary text (`--ink`, #17211F), page background (`--paper`, #F4F3EE), card surfaces (`--paper-raised`, #FFFFFF), hairline borders (`--line`, #DEDCD1), a ledger-teal `--accent` (#0B6B5C) and `--amber` (#B9781F) for "review this." Together they form the house default palette in `artifact-style.md`.